**Does the compliance feed show when synced files get deleted? I want to see the start and the finish.**

It does, with a separate activity type for each. In the Compliance API feed at `GET /v1/compliance/activities`, `org_sync_deleting_synchronized_files_started` marks that the organization began deleting synchronized files, and `org_sync_synchronized_files_deleted` marks that its synchronized files were deleted. You can request both through the `activity_types[]` filter, which can't be combined with `exclude_activity_types[]`:

```
GET /v1/compliance/activities?activity_types[]=org_sync_deleting_synchronized_files_started&activity_types[]=org_sync_synchronized_files_deleted
```